# Configuration review: four MCP servers for Claude for Microsoft 365

An admin wants these entries to be usable in the Claude add-in for Excel, PowerPoint, Word, and Outlook, where members sign in through the Enterprise Admin Console. Custom servers live under "Managed MCP servers" on the Connectors page under Desktop 3P.

| Server | Relevant setting |
| - | - |
| A | "URL" contains `{{name}}` |
| B | "Tool policy" has one rule, set to "allow" |
| C | "Headers helper script" supplies an API key |
| D | The built-in "Web search" server |

**A is skipped.** Neither "URL" nor "Headers" may contain a placeholder in double braces.

**B is skipped.** The add-in can't apply tool rules, so even an "allow" rule removes the whole server. Because the rule is in the server's own "Tool policy", all members lose it, and no group's permission policy can clear it. Had the rule been in a group's permission policy, every member of that group would lose the server, even if another of their groups selects it without a rule.

**C is skipped.** "Headers helper script" must be empty. The console suggests that script when it refuses credential-like headers such as `Authorization` or `X-API-Key`, but with console sign-in the add-in has no supported way to send a fixed key or token. Use OAuth sign-in instead.

**D is skipped.** The add-in doesn't use the built-in "Microsoft 365", "Web search", or "GitHub" servers.

Also confirm that "Transport" is "Streamable HTTP" (or "SSE (legacy)" if the server also accepts Streamable HTTP) and that "OAuth" is "None" or "Auto-register (dynamic client registration)".

Members never see skipped servers, and neither the add-in nor the console gives a reason. With these four alone, the "Connectors" menu would be missing or say "No connectors available".